**My understanding is that the `3-statement-model` command in Claude for Financial Services works from my own template file, and asks me for one if I leave it out. Correct?**

That's correct. In Anthropic's financial-services repository, the `3-statement-model` command of the financial-analysis plugin accepts one argument, a path to a template file. The header of the command file shows this hint:

```
argument-hint: "[path to template file]"
```

When you provide a file path, the command tells Claude to use that file as the template for the model, which covers the Income Statement, Balance Sheet and Cash Flow Statement. When no path is given, the instruction is for Claude to ask you for your model template.